**How Anthropic's enforcement status on a user profile is computed**

A user profile in the Claude API (the beta `BetaUserProfile` object, returned by `POST /v1/user_profiles`) is a record of an entity that a platform serves, such as one end-user of its product. Its `enforcement_status` field summarizes Anthropic's position on that entity in one of four values: `unrestricted`, `pending`, `restricted` or `banned`. Anthropic derives the value from the profile's open enforcement actions (restrictions and bans) and from any identity check under review. The field is absent under the `user-profiles-2026-09-04` and earlier beta headers.

The rules are tried in order, and the first one that applies sets the value:

1. `banned` while any open action is a `ban`.
2. `pending` while four things hold together: a restriction that an identity check can clear is open, the end user has submitted that check, Anthropic's review of it has not ended, and no open action has the `reason` `account_compromise`.
3. `restricted` while any action is open.
4. `unrestricted` while no action is open.

Because of the order, a profile with a submitted check under review and an open `account_compromise` restriction reads `restricted`, not `pending`.

This status is separate from `account_status`, which lives in `external_user_details`. That object holds what the platform states about the entity, and Anthropic does not verify it. All of its fields are present in the response and stay `null` until the platform supplies a value.

The profile's `updated_at` (last-modified time, RFC 3339) is not a reliable signal for enforcement changes. It normally updates shortly after Anthropic gives or withdraws an approval, but other changes to the statuses that Anthropic reports do not always move it. Read `enforcement_status` itself.